**How long is the code in Zoom's callback URL good for?**

Five minutes. The OAuth guide in the partner-built Zoom plugin, in Anthropic's knowledge-work-plugins repository, says a Zoom authorization code expires in 5 minutes and should be exchanged immediately. This code is the `code` query parameter that Zoom adds to your redirect URI after the user clicks "Allow" in User Authorization OAuth. The guide's example performs the exchange inside the `/callback` route itself: it verifies `state`, then POSTs the code to `https://zoom.us/oauth/token` with `grant_type=authorization_code`. The 5-minute limit applies to the code; the access token you receive in return lasts 1 hour.